**Design note: the cost of changing the organization count in Claude Enterprise**

*Context.* How many organizations a company runs is settled in Structure & Identity, the first of the five decisions in a Claude Enterprise rollout. An organization is the boundary around members, groups, settings, and data, and all the other decisions sit inside the count chosen here.

*Cost of reversal.* Merging or splitting organizations takes a full rebuild, because nothing crosses the organization boundary. Splitting one organization into two involves three pieces of work:

- standing up a second organization,
- sorting out domain verification across both, and
- re-provisioning the members who move.

Merging two organizations into one meets the same wall from the opposite side. Either change disrupts the people affected, which should be weighed before committing to it.

*Asymmetry.* The options for growth don't cost the same. Adding a separate second organization later is cheaper than pulling apart a single organization that was consolidated too much.

*Implication for the data-isolation question.* One valid reason to run several organizations is that regulation or a contract requires one part of the company to be walled off from another's data. Where such a requirement exists, the boundary goes where the requirement is, and the company's compliance owner must first confirm that an organization boundary satisfies it. Placing that part of the company in a shared organization and separating it afterward would mean the full rebuild described above.